A day spent shaping a strong story instead of facing a blank page was the benefit, beyond speed, that David-Alexandre Jost saw in drafting a grant with Claude. The story was about Sage, the AI epilepsy assistant of the Epilepsy Foundation, where Jost leads technology and innovation. He said he was carrying what he learned to the Foundation's core and development teams. The project that produced those lessons was the Foundation's AWS Imagine grant submission.